**Step EX-4 of tres-wallets-upload: the pending queue**

Step EX-4 of the tres-wallets-upload skill, in the TRES Finance plugin for Claude Code, accumulates exchange accounts before anything is uploaded. After credentials are collected, Claude stores the account in a pending queue and displays the running list:

```
Queued accounts:
1. My Binance Account (BINANCE_EXCHANGE)
```

It then asks whether to add another exchange or proceed to upload. Adding another loops back to step EX-1, the start of the exchange flow, with the queued accounts preserved.